`ownedSession()`, defined in `lib/owned-session.ts`, is the check that every route under `/api/sessions/[id]` runs first in Anthropic's assistant-ui Managed Agents quickstart. The id must parse, resolve, belong to the quickstart's agent, carry the quickstart's metadata tag, and not be archived. The check exists because the id arrives from the browser and becomes an API path parameter, while the server key can see the whole workspace. Files are scoped to sessions too: uploads post to `/api/sessions/[id]/files`, and downloads check the file id against that session's own file set.